Opening Claude Cowork in Claude Desktop is usually what brings its local isolated environment up, and quitting Claude or signing out is what ends it. The start is on demand: it happens the first time something needs the environment. What follows this lifecycle is the Cowork virtual machine, where shell commands and code run on the user's computer.